Listing models under another workspace's sign-in does not require switching the active profile of the Claude Platform `ant` CLI and switching back. With `default` active, one command can borrow the saved profile `other-ws`, and later commands continue with `default`. Prefix the command with an environment assignment, as in `ANTHROPIC_PROFILE=other-ws ant models list`, or use the flag form, `ant --profile other-ws models list`.